**Settings for the DestVI reference model**

Up to 200 epochs and `n_latent=20` are the settings that Anthropic's bio-research plugin uses when fitting the reference model in step 4 of its DestVI workflow. The annotated single-cell object `adata_sc` is first registered with `layer="counts"` and `labels_key="cell_type"`, and once training ends the scvi-tools skill plots `history['elbo_train']`. The class being trained is CondSCVI, found in `scvi.model`.

```python
scvi.model.CondSCVI.setup_anndata(adata_sc, layer="counts", labels_key="cell_type")
sc_model = scvi.model.CondSCVI(adata_sc, n_latent=20)
sc_model.train(max_epochs=200)
sc_model.history['elbo_train'].plot()
```